`auto_raise.expires_at` in List Effective Spend Limits, a Claude API endpoint for Claude Enterprise organizations only, marks when an automatic raise of a member's per-user limit expires. It is an RFC 3339 datetime set to the start of the limit's next period. Expiry and reversal are separate moments: the limit stays at the raised amount until Anthropic reverts it some time later, which is why the datetime can lie in the past.